**Reading per-level results from a stepped MCP load test**

After an MCP Inspector load run started with `--load-steps` or `--load-ramp`, the top-level figures in the summary are totals across every stage, so they don't describe any single load level. The results for one level sit in a complete summary of their own, identified by the fields `stage`, `stepBy` and `level`. These per-level summaries are the entries of the `stages` array, and only stages that actually ran appear in it.